**I thought `SendMessage` was an agent teams thing. Do I have to enable agent teams before Claude can resume a subagent?**

No. In Claude Code, `SendMessage` works without agent teams being enabled, and it is the tool Claude uses to resume a subagent. Claude puts the agent's ID or name in the `to` field, and the subagent continues its earlier work.

Agent teams are required only for structured team-protocol messages, such as `shutdown_request` and `plan_approval_response`. An ordinary follow-up, such as asking a finished reviewer subagent to look at one more module, is not one of those messages. Ask Claude to resume the subagent, and Claude makes the `SendMessage` call for you.